Eight factors frame an attorney's review of possible trademark confusion in this template: how similar the marks are, how similar the goods or services are, channels of trade, consumer sophistication, the prior mark's strength, intent, actual confusion, and likelihood of expansion, also called bridge-the-gap. Each one receives a single-line flag plus a direction showing whether it weighs toward conflict, against conflict, or is mixed. The table appears in the memo of `/ip-legal:clearance`, a skill in the ip-legal plugin of Anthropic's claude-for-legal GitHub repository.